**Counting tokens without forgetting the cache**

Mei runs a language-practice chat built on the Anthropic Python SDK. Her code summarizes the conversation when it grows too big, but it measures size by adding only `input_tokens` and `output_tokens`.

The manual context compaction loop in the Claude Cookbook (November 2025) also counts cache tokens, both those written to the cache and those read from it. All four numbers come from `response.usage`, where `response` is the result of `client.messages.create`:

```python
usage = response.usage
total_input_tokens = (
    usage.input_tokens
    + (usage.cache_creation_input_tokens or 0)
    + (usage.cache_read_input_tokens or 0)
)
total_tokens = total_input_tokens + usage.output_tokens
```

The `or 0` treats an empty cache field as zero. Mei runs this after every response and compares `total_tokens` with her threshold. When it is higher, she requests a summary and replaces the history with it. This hand-written check is for chat apps without tools, where the SDK's automatic `tool_runner` compaction isn't available.